**Briefing: the Mixpanel plugin in the Claude marketplace**

Mixpanel has a plugin listed among the plugins in the Claude marketplace, at claude.com/marketplace/plugins/mixpanel. The listing carries the label "Anthropic verified".

*What it supplies.* The plugin consists of Mixpanel skills, and their intended users are AI coding agents. The listing's own description opens with the phrase "Mixpanel skills for AI coding agents" and then names the areas those skills address.

*The five areas.* The skills cover:

1. analytics
2. dashboards
3. experiments
4. lexicon
5. tracking implementation

*What it works with.* The listing names two companions for the plugin. One is the Mixpanel MCP server, where MCP stands for Model Context Protocol. The other is the mixpanel-headless SDK, where SDK stands for software development kit. The listing joins the two with "or": "Works with the Mixpanel MCP server or the mixpanel-headless SDK." Either one is therefore a named option for use with the plugin.

*In one sentence.* The Mixpanel plugin is an Anthropic-verified marketplace entry whose skills give AI coding agents coverage of five Mixpanel areas, from analytics to tracking implementation, and it works alongside the Mixpanel MCP server or the mixpanel-headless SDK.